Moving items and pages through approval is part of the Agility workflow, and two tools carry workflow in their names: `manage_content_workflow` and `manage_page_workflow`. Retrieval of content goes by `get_content_item` and `get_content_items`. Pages are composed from zones and modules, and `reorder_page_modules` refers to those modules. Removal is covered by `delete_content_item` and `delete_page`, with DELETE typed as confirmation. All seven are content and page tools of the Agility CMS MCP server, as shown in its Claude marketplace listing.